**Am I right that the campaign planning skill in the Meta Ads Skills - Automations.app plugin builds one plan around several objectives at once?**

No. The skill, named meta-ads-campaign-planning, aligns the campaign to one objective. It plans a Meta Ads Manager campaign, and besides the single objective the plan is tied to a conversion location and a measurable business outcome. The part that does span more than one thing is the platform: the campaign is planned across both Facebook and Instagram. The skill is one of twelve AI agent skills for cross-platform Meta advertising in the plugin that Automations.app offers through the Claude marketplace.